A caller who holds only `roles/claude.viewer` and tries to validate a stored MCP OAuth credential on Claude Models on Google Cloud (Anthropic managed) gets an HTTP 403 error from Google Cloud. The request in question is `POST /v1/vaults/{vault_id}/credentials/{credential_id}/mcp_oauth_validate`. It needs an IAM permission that applies to no other route and that the Viewer role leaves out: `vaults.verify`, which the predefined User and Admin roles (`roles/claude.user`, `roles/claude.admin`) contain.